An analyst reading a Security posture event from the Compliance API Activity Feed can easily confuse what happened to an attestation with the value it holds. An attestation is a person's recorded statement about a security control, and a security control is one recommended setting or practice. In `org_security_control_attestation_updated` activities, what happened to the attestation is in `action`, while its value is in `status`. The setting or practice concerned is named in `control`.